**`chat:newline` and `chat:submit` in Claude Code**

`chat:newline` and `chat:submit` are actions that you can map in the Claude Code keybindings file, which determines the keys Claude Code responds to. Mapping these actions lets you bind newline to a different key. It also lets you swap the usual behavior, so that Enter inserts a newline and Shift+Enter submits the message. By default, Enter submits.